A developer using Anthropic's SDK for Python or for TypeScript has two ways to supply an API key, according to the evaluation set of the Claude Cookbook RAG (retrieval augmented generation) guide from July 2, 2024. One is explicit: hand the key over as a parameter at the moment a new Anthropic client is constructed. If that parameter is left out, the SDK falls back on the environment variable named `ANTHROPIC_API_KEY`.